A gym chain's office manager has no engineers and little spare time. She fears that an automated support assistant will need weeks of tuning before it sounds acceptable, and that she will end up switching to another model afterward.

Anthropic's case study on Chatbase, a customer support platform that uses Claude, speaks to both fears. It reports that Chatbase customers consistently stuck with Claude after implementing it. The explanation it offers is that Claude's natural tone and its understanding of context made it effective for customer support without requiring extensive customization. These are the case study's claims about Chatbase's customers, made without naming a specific Claude model version, and they describe less setup work, not a complete absence of it.